A daily or month-end reconciliation can compare the general ledger with the subledger, either for one trade date or for a whole period. When positions or transactions fail to match, the resulting breaks need to be surfaced and sorted by likely cause. Within the Fund Admin plugin, listed in the Claude plugin marketplace, that job falls to the gl-recon skill.